Cresta's Conductor, an agent that helps build other agents, draws on historical conversations to help teams identify where a human should stay in the loop and where the model can be given room to adapt. Setting those boundaries does not finish the work. Developers still need to test the deterministic pieces against the requirements they are meant to enforce, and to revise those tests as the underlying business rules change.